A backend developer already has her own request loop around Claude and wants to add web browsing while keeping control of each step.

The beta browser toolset (`browser_toolset_20260801`) in the Anthropic Python SDK works without the tool runner. She passes her driver instance, `browser`, in the `tools` of `client.beta.messages.create()` and answers each browser `tool_use` block in the reply, `message`, with `browser.tool_result(tool_use)`.

```py
from anthropic.types.beta import BetaToolResultBlockParam

uses = [b for b in message.content if b.type == "tool_use" and b.toolset_name == browser.toolset_name]
results: list[BetaToolResultBlockParam] = []
for use in uses:
    if results and results[-1].get("is_error"):
        results.append({
            "type": "tool_result", "tool_use_id": use.id, "toolset_name": use.toolset_name, "is_error": True,
            "content": "Not executed: an earlier action in this turn failed.",
        })
    else:
        results.append(browser.tool_result(use))
```

A refusal or failure comes back as an `is_error` result. From then on, her loop must not run the turn's later browser actions. Each skipped `tool_use` still needs a result, which the first branch supplies.